**Surely cost is just tokens times price? Why would a Claude cost search have to declare a "pricing basis"?**

Because one run has several defensible prices, and they can differ severalfold. The pricing basis is the set of accounting choices behind a cost figure, and a cost-reduction search for a Claude-powered app should lock and state it up front:

- which price sheet is used
- whether the figure is cache-adjusted
- whether promo or standard pricing applies

Caching drives much of the gap. Cached input is billed well below fresh input, so a cache-adjusted accounting and a flat one, which prices all input as fresh, separate fast at high cache rates. The cost gate for adopting a change is measured at the stated basis, so every candidate needs to be priced the same way.